Gathering information from several websites is work that starts and ends in a browser. Claude has to open pages, read what they say and interact with them, with no need to touch another desktop application. The computer use tool, which controls a desktop through screenshots, mouse and keyboard, is not the best match for such a job. Claude Platform has a tool meant for tasks that stay inside webpages, running in your own browser environment: the browser use tool.